**Writing up how Claude Opus 5.5 was tested and deployed**

A researcher preparing a summary of Claude Opus 5.5 wants to cite its safety evaluations and describe the decisions behind deploying it. Context window, price and model ID tables won't supply that material. The document that does is kept on Anthropic's main site rather than among the Claude Platform docs: it is the Claude Opus 5.5 system card, available at https://www.anthropic.com/claude-opus-5-5-system-card.